**Where an image's data comes from**

The origin of the image data is the one thing reported about an image in a deployment's initial user message, one of the events a session receives right after it is created. Terraform users of Anthropic's provider read it from `source`, which cannot be set. It is the single attribute of the `image` block under `items.initial_events.user_message.content` in the `anthropic_beta_deployments` data source.

```text
content
  image
    source   # source of the image data
```